**Who put `review-notices/` in our bucket, and should we be writing there?**

Anthropic did, and it's Anthropic's prefix to write. On Claude Platform, a customer-owned bucket for Enterprise Frontier Safeguards (EFS, in beta) separates Transcripts and Safety Cases by prefix:

| Prefix | Contents | Writer |
| --- | --- | --- |
| `transcripts/` | Transcripts | Anthropic |
| `review-cases/` | Safety Case files | Anthropic |
| `review-summaries/` | Safety Case files | Anthropic |
| `review-notices/` | Safety Case files | Anthropic |
| `review-responses/` | Your team's responses | Your team |

Your writes belong under `review-responses/`. No Anthropic role is able to write, change or delete the files there.